Transferring ownership, adjusting sharing permissions and adding collaborators are access-related tasks that Claude can carry out through one of the connections on the Claude marketplace. Managing data tables and organizing files and pages appear in the same description. The connection in question is Zoom Canvas, and its marketplace listing is where these five abilities are claimed for Claude once a user connects it.